Twelve point is the smallest size allowed for body text on the lesson pages that Claude lays out on a Design canvas for a teacher to print. Labels on writing spaces follow a separate rule: each one matches the type size of the question it answers. Both requirements appear in the Design canvas guide of the `k12-lesson-plan-creation` skill, published in the GitHub repository anthropics/k12-teacher-skills.